**Q: I came across a "Contact Center Integration" use case in the Zoom plugin for Claude. What is it meant to help with?**

It covers building support and engagement workflows with Zoom Contact Center across app, web, and mobile surfaces. The Zoom plugin is a partner-built Claude plugin for planning, building, and debugging Zoom integrations, and it lives in the GitHub repository anthropics/knowledge-work-plugins under `partner-built/zoom-plugin`. The Contact Center Integration use case is one of its guides. It lists the skills a developer needs, describes the three surfaces to choose from, sets out a five-step core architecture, and names several high-value use cases. For more depth, it points to the `SKILL.md` and `RUNBOOK.md` files of the plugin's `contact-center` skill.